**Comparing three tool families in the Craft plugin for Claude**

The Claude Marketplace page for the Craft plugin lists 24 tools covering blocks, Markdown, collections, collection schemas, collection items, tasks, documents and folders. Three families account for 19 of them: blocks with Markdown (seven tools), collections (eight) and tasks (four). Every tool name ends in a verb, which makes the families easy to set side by side.

| Verb | Blocks and Markdown | Collections | Tasks |
|---|---|---|---|
| list | none listed | `collections_list` | none listed |
| get | `blocks_get` | `collectionSchema_get`, `collectionItems_get` | `tasks_get` |
| create | none listed | `collectionSchema_create` | none listed |
| add | `blocks_add`, `markdown_add` | `collectionItems_add` | `tasks_add` |
| update | `blocks_update` | `collectionSchema_update`, `collectionItems_update` | `tasks_update` |
| delete | `blocks_delete` | `collectionItems_delete` | `tasks_delete` |
| move | `blocks_move` | none listed | none listed |
| revert | `blocks_revert` | none listed | none listed |

Tasks and collection items share the same four verbs: get, add, update and delete. Blocks have those four and two more, move and revert. Among all the tools on Craft's page, `blocks_revert` is the only one with revert in its name, and `markdown_add` is the only one named for Markdown.

The collection family is the largest of the three and uses three prefixes. `collections` carries one tool, `collectionSchema` carries three and `collectionItems` carries four. Schemas use the verb create where items use add, and Craft's page shows a delete tool for items but none for schemas.